**Our shared request builder attaches `top_p` and `top_k` to every Messages API call. Will that survive a move from Claude Haiku 4.5 to Claude Sonnet 5.6?**

It won't. Claude Sonnet 5.6 returns a 400 error whenever the sampling parameters `temperature`, `top_p` or `top_k` appear in the request body, and setting them to their default values doesn't help. Make the builder omit all three for this model, and describe the behavior that you want in the prompt. Code from Claude Sonnet 4.6, Sonnet 4.5 and Sonnet 4 needs the same cleanup. One exception depends on the API version: before `2026-10-21`, the error appears only for a non-default value, or when `temperature` and `top_p` are sent together.